Suppose a community skill bundles a PDF of 16 CFR 312 and the eCFR now shows different wording. The check has failed, so the author either updates the references and pushes a new commit, or changes the date only after the bundled text agrees with the official text again. Editing a file or committing code does not count as verifying; actually opening the `verified_against` URLs and confirming a match does. That is the meaning Anthropic's legal-builder-hub plugin, in the claude-for-legal repository, gives to `last_verified`.